Tier 1, Tier 2 and Tier 3 describe three states of a Model Context Protocol (MCP) SDK. Tier 1 SDKs are fully supported and implement every non-experimental feature of the protocol, and that includes optional capabilities such as sampling and elicitation. Tier 2 SDKs are actively maintained and are working toward full support of the specification. Tier 3 covers SDKs that are experimental, partially implemented or specialized.